**Building a multiagent roster in Go. Examples disagree on whether the constructor ends in `Agent` or `Agents`, and on the arguments. Which is right?**

It depends on your release of Anthropic's Go SDK. Throughout v2 (Claude API version 2026-10-21), the beta Managed Agents roster constructors for agents and advisors take no `type_` argument, so an example passing one predates v2.

Spelling varies within v2. Older v2 versions use `BetaManagedAgentsMultiagentRosterEntryParamsOfBetaManagedAgentsAgents` and `BetaManagedAgentsMultiagentRosterEntryParamsOfBetaManagedAgentsAdvisors`. The latest version drops the final `s`: `BetaManagedAgentsMultiagentRosterEntryParamsOfBetaManagedAgentsAgent` and `BetaManagedAgentsMultiagentRosterEntryParamsOfBetaManagedAgentsAdvisor`. The constructors are named after union fields that were renamed the same way, to `OfBetaManagedAgentsAgent` and `OfBetaManagedAgentsAdvisor`. If Go reports `undefined`, try the other spelling.